**In TypeScript I call `mcpTools(tools, mcpClient)` with the whole list. Surely every Anthropic SDK takes the same two arguments?**

Most do, with Python and C# as the exceptions. This client-side helper converts Model Context Protocol (MCP) tools into Claude API tools for the SDK's beta tool runner.

These languages take the tools plus a client or session:

- TypeScript: `mcpTools(tools, mcpClient)`
- Go: `mcp.NewBetaTools(tools, session)`
- Java: `BetaMcp.mcpTools(tools, mcpClient)`
- PHP: `BetaMcp::tools($tools, $mcp)`
- Ruby: `Anthropic::Mcp.tools(tools, mcp_client)`

C# takes only the client: `BetaMcp.ListToolsAsync(mcpClient)`. Python converts a single tool per call with `async_mcp_tool(tool, mcp_client)`, so you loop over the server's list:

```python
tools_result = await mcp_client.list_tools()
tools = [async_mcp_tool(tool, mcp_client) for tool in tools_result.tools]
```